Prompt caching on Claude Platform is sensitive to `budget_tokens`, the budget of the deprecated extended thinking setting. A new budget value causes cached messages to miss, and cached tools and system prompts can miss as well. A Claude Sonnet 4.6 conversation with a breakpoint in its first message shows the effect. The first request, with a budget of 4,000, wrote 1,370 tokens. The second kept 4,000 and read those 1,370. The third used 8,000, read 0, and wrote 1,370 again.